**Q: File params in the Anthropic Java SDK: can I hand over a stream or a file path?**

You can use either one. Version 0.7.0 of the Anthropic Java SDK, released on 2025-03-06, began accepting both `InputStream` and `Path` for file params, the request parameters that carry a file. `InputStream` is Java's type for reading a stream of bytes, and `Path` is Java's type for a location in the file system. The change landed one day after version 0.6.0 (2025-03-05), which refactored the multipart form-data implementation as a breaking change. A project on 0.6.0 or older predates the `InputStream` and `Path` options.